Rosa looks after the back office of a regional furniture wholesaler, and her team has an agent deployment on Claude Managed Agents. On Monday morning she wants to see the times it has run, and she has no identifier for any particular one of them to start from.

The Claude API beta covers this with the List Deployment Runs endpoint. It uses the HTTP method GET on this path:

```
GET /v1/deployment_runs
```

The path contains no placeholder, so Rosa does not need a run's ID to write it. That is what separates it from Get Deployment Run, the companion endpoint in the same beta reference, whose path `/v1/deployment_runs/{deployment_run_id}` ends in the ID of one run. For listing deployment runs, she sends the GET request to `/v1/deployment_runs` itself.